Some sessions of a flagged agent may still be active when an administrator is ready to clean up after a risk detection fix in Claude Managed Agents. The order matters here: stop that activity before choosing between a tool update and an archive for each session. An archive is final, and the session's files may not survive it, so make that choice deliberately. The action that comes ahead of both options is to interrupt any running sessions.